A dog-grooming franchise is writing a setup guide for the TypeScript service that drafts its appointment reminders with Claude. The author has seen the client created three different ways in old branches and needs to tell newcomers which to pick.

The Claude API TypeScript client is configured through the `Anthropic` constructor, and each form has its own case.

With no arguments, it resolves credentials from the environment. This is the preferred form for local development:

```typescript
const client = new Anthropic();
```

An explicit key is only for code that must inject a specific key:

```typescript
const client = new Anthropic({ apiKey: "your-api-key" });
```

A key that is not scoped to one workspace calls for the workspace id in a default header:

```typescript
const client = new Anthropic({ defaultHeaders: { "anthropic-workspace-id": "wrkspc_..." } });
```

For groomers' developers working on laptops, the guide recommends the no-argument form and warns against hardcoding a key.